Marta is sketching the request router for an MCP client used by video editors. Rendering jobs run in the background on a server, and she needs to know which calls her client must be able to send to check on a job, keep it moving, or call it off.

The Tasks Extension for the Model Context Protocol, proposed in SEP-2663 (created 2026-04-27), introduces exactly three methods:

- `tasks/get`
- `tasks/update`
- `tasks/cancel`

A task is the asynchronous handle a server may return from `tools/call` instead of a finished result. The polling lifecycle lives in `tasks/get` and `tasks/update`, while `tasks/cancel` covers cancellation. The older blocking `tasks/result` method is not among them, because the proposal removes it. Marta should confirm the details against the current MCP specification and its changelog, since SEP-2663 is a Final historical record that omits later changes.